A sheet-music archive's cataloguing tool files all client-side failures under "bad request". This week the bucket holds three unrelated cases: a session ID that was mistyped, a request with a required field left out, and a request stuffed with an enormous amount of scanned text.

Claude Managed Agents (beta) gives each of them its own status and `error.type`:

| Case | Status | Error type |
|---|---|---|
| The resource doesn't exist | 404 | `not_found_error` |
| Malformed, or missing required parameters | 400 | `invalid_request_error` |
| Body exceeds the maximum allowed size | 413 | `request_too_large` |

Splitting the bucket along these lines tells the archive where to look. After a 404, the ID needs checking. A 400 sends the developer to the shape of the request, with `error.message` describing the fault. For a 413, the body has to shrink below the limit.